**More than 30 tools for Asana work in Claude Code**

Over 30 tools for managing projects and tasks become available to Claude Code when it is linked to Asana's work management platform. A developer reaches them with ordinary natural language commands, right inside their development environment. That figure of "30+" is the claim made in the Claude plugin marketplace listing for the Asana plugin.